**Progress updates for an agent interface**

*Our agent on the Claude API chains a lot of tool calls, and the UI looks frozen in between. Can the model itself tell the user what it's up to?*

On some models, yes. Certain Claude models write short progress notes between tool calls, and the `display` field on the thinking configuration can make those notes stream. Of that field's behaviors, this is the one meant for an agent UI, while the readable thinking summary is the one for chat.

Not every model writes such notes, so look up the value and the supported models in the Thinking documentation first. After the change, time how soon the user first sees anything, and run your eval as for any latency change.